**Sending a photographer's signed image for analysis**

A wildlife photo contest wants Claude to measure the resolution and color range of each entry. Some entries already hold signed origin metadata, and the organizer's developer plans to park untouched originals in a second location, assuming an upload rewrites that metadata.

The Files API on Claude Platform stores uploads as-is. Any Content Credentials, the C2PA signed manifests that sit in a file's metadata, stay in the stored file just as the entrant supplied them. The signing done on the Claude API concerns supported media files that Claude produces in the code execution sandbox.

An entry is uploaded with the Python SDK and referenced in a `container_upload` block:

```python
file_object = client.files.upload(file=Path("entry.jpg"))

response = client.messages.create(
    model="claude-opus-5-6",
    max_tokens=4096,
    messages=[{"role": "user", "content": [
        {"type": "text", "text": "Report this photo's resolution and color range"},
        {"type": "container_upload", "file_id": file_object.id},
    ]}],
    tools=[{"type": "code_execution_20250825", "name": "code_execution"}],
)
```